**Q: What ships with Sales Pipeline for GoHighLevel? Connector and skill names, please.**

The MakeBox plugin, listed in the Claude plugin marketplace, includes one connector and six skills. The connector is Makebox Ghl, which connects to `mcp.makebox.ai`. The skills are:

- `find-stuck-deals`, which finds deals that have been in one stage too long.
- `forecast-sales`, which estimates which deals may close in a period and for how much.
- `more-gohighlevel-tools`, which reads or changes parts of GoHighLevel other than deals.
- `plan-next-step`, which states the next step for one deal.
- `show-pipeline-board`, which shows the pipeline as a board.
- `update-deals`, which moves, changes, closes or adds deals after approval.